**Q: After onboarding with cwc-makers, what are the files at the top level of `/flash/` on the Cardputer-Adv?**

The cardputer-buddy skill in Anthropic's cwc-makers plugin describes the layout of the Cardputer Buddy app bundle, the MicroPython code installed on the device. Besides the `apps/` directory, the top of `/flash/` holds these files:

```
/flash/
├── main.py              launcher menu (replaces UIFlow's boot flow)
├── buddy_*.py           shared libs (BLE, UI, state, protocol, chars)
├── burst_frames.py      sprite frames
```

`main.py` is the launcher menu, and it takes the place of the boot flow of UIFlow, the firmware flashed during onboarding. Files matching `buddy_*.py` are shared libraries covering BLE, UI, state, protocol and chars. Sprite frames are kept in `burst_frames.py`.